**Retrieve Message Batch results: response format**

The Retrieve Message Batch results endpoint of the Claude API, `GET /v1/messages/batches/{message_batch_id}/results`, streams its response as a `.jsonl` file. Every line of that file is its own JSON object, and each object holds the result of exactly one request from the Message Batch. A client therefore parses the response line by line rather than as one JSON document.